**One of my Claude Tag Bundle's credentials shows `read_only: true` and `path_prefixes: null`. Does that null mean it's open to all paths, and how do I edit it?**

Don't read that null as "all paths". In a credential object returned by the beta Claude Tag Bundle API, `path_prefixes` is null whenever `read_only` is true. An empty list is what signals that every path is allowed. The confusion is understandable, since in the body of a create request null and `[]` both allow every path.

As for editing, `read_only: true` means the API can neither update nor delete that credential. A person has to change it in claude.ai.